# How to look up one work item with curl and a Claude API key

A work item is a unit of work in a self-hosted environment. The Claude API's Get Work Item endpoint, which is in beta, returns the details of a single one. These steps call it directly at `api.anthropic.com`.

1. **Gather the two identifiers.** The route is `GET /v1/environments/{environment_id}/work/{work_id}`. Put the environment's ID in `ENVIRONMENT_ID` and the item's ID in `WORK_ID`. Each is a string.

2. **Pick the credential.** Set `ANTHROPIC_API_KEY` to a Claude API key. Neither the environment key nor the work item's own `secret` will work, because this endpoint rejects both. If you are on Claude Platform on AWS or Claude Models on Google Cloud (Anthropic managed), authenticate with that platform's credentials instead of a Claude API key.

3. **Add the version and beta headers.** Anthropic's example requests for this endpoint send `anthropic-version: 2026-10-21` together with `anthropic-beta: managed-agents-2026-04-01`.

4. **Send the request.**

```bash
curl https://api.anthropic.com/v1/environments/$ENVIRONMENT_ID/work/$WORK_ID \
    -H 'anthropic-version: 2026-10-21' \
    -H 'anthropic-beta: managed-agents-2026-04-01' \
    -H "Authorization: Bearer $ANTHROPIC_API_KEY"
```

The key travels as a bearer token in the `Authorization` header.

Three headers are defined as optional for Get Work Item. `anthropic-version` is a string, `anthropic-beta` is an array of AnthropicBeta values, and `anthropic-workspace-id` is a string. The command above uses the first two and leaves out the workspace header.